After upgrading, an insurance-quoting team turned on TLS for the egress gateway and added a few other settings. Now they want the previous version back, and a developer proposes shutting everything down first and sorting out the configuration afterward.

For self-hosted Claude Managed Agents, some of that sorting has to happen before shutdown. Each setting added since the upgrade has rollback steps in the documentation inside the new release's archive. Certain settings, TLS for the egress gateway among them, must be undone while the new release is still running. Write down each thing you undo.

The team should also read `CHANGELOG.md` in the new archive, which lists extra work for going back from each release. That work gets added to two steps shared by redeploying the old release and restoring a backup: preparing the old release's files and turning off idle cleanup.